**Troubleshooting: a Claude meta-summary shows ranges or two companies in one role**

*Applies to:* the Python meta-summarization example in the Claude Cookbook guide "Summarization with Claude" (August 7, 2024), which summarizes chunks of text separately and then merges them in a final call to `claude-sonnet-5-5`.

**Symptom.** A field that should hold one value holds a span, or a role lists more than one party. The published output for three combined subleases showed this pattern:

```
- Sublessee: NanoSphere Solutions, Inc. and Quantum Dynamics, LLC (California LLC)
- Description: Approximately 15,000-25,000 square feet of office and laboratory space
- Security Deposit: $450,000-$787,500
```

**What to check first: the input.** The example glues the related documents together before any chunking happens:

```python
text = document1 + document2 + document3
long_summary = summarize_long_document(text)
```

`summarize_long_document` therefore receives one string that contains three agreements, and it returns a single summary for all of them.

**What to check next: the requested format.** The final prompt asks for one set of six sections, the same ones used for the chunk summaries: parties involved, property details, term and rent, responsibilities, consent and notices, and special provisions. Each is a bulleted list nested in an XML header such as `<term and rent>`. That layout has one place for the security deposit and one for the sublessee, however many agreements went in.

**What to do.** If an overview of the related set is the goal, read the ranges and multiple names as the combined view of three subleases. If you need each agreement's own figures, call `summarize_long_document` once per document.

**Related entry.** A field that reads "Not specified" follows the prompt's instruction for information that is not explicitly stated.